**When to omit the user profile ID on Amazon Bedrock**

Adding an end customer's user profile ID to every outgoing Claude request on Amazon Bedrock is too broad a rule. The code needs two exceptions. One depends on how work is submitted: batch inference jobs go without the ID. The other depends on the model: all models accept the ID but one, and sending it to that model risks a `400`. That model is Claude Opus 4.1. Any request that omits the ID goes unattributed to an end customer.